A medication-free wellness newsletter tool retries every authentication failure as though it were a glitch, so it loops for an hour after a yoga retreat disconnects its billing. The tool uses Linked billing (Claude Platform OAuth, beta) to charge Claude API requests to each customer's Claude organization, and an ended connection can surface as either of two errors:

- `user_profile_billing_not_authorized`: requests billed to that customer are typically refused with this error within about 10 seconds, provided that the app still exists and no new connection replaced the ended one.
- `401 authentication_error`: a request that carries the ended connection's access token can get this error instead.

The tool should handle both as possible signs of an ended link. The developer's User profiles page shows the retreat's profile as **Unlinked**, and the same profile can be used to link the retreat again.